Many trends that fill industry conversation take years to have any material effect on a given company's customers. For that reason a product manager should be cautious about "trend of the year" hype cycles and ask whether their own customer data shows people requesting or experiencing the change. That advice comes from competitive-brief, the competitor-analysis skill in the product-management plugin of Anthropic's anthropics/knowledge-work-plugins repository.